**Running the demo and seeing who called what**

Before a workshop on agent design, an instructor named Hana wants a short live demonstration that shows both the final result and a tally of what each agent did.

The Claude Cookbook recipe "Async multi-agent orchestration" (June 2026) suits this. It is a notebook that runs on the public Anthropic Python SDK and `asyncio` with any API key, typically in under thirty seconds. Its async subagents demo, in which a lead agent spawns and dismisses helper agents, starts from one cell:

```python
answer = await run_spawn_lead()
print(f"\n[lead final answer]\n{answer}\n\nTool-call summary:")
print_trace()
```

`run_spawn_lead()` returns the lead's final answer. `print_trace()` then prints a per-agent summary of tool calls. In the sample run with Claude Opus 4.8 (`claude-opus-4-8`), one of its lines read:

```
helper1: 1×sleep, 1×send_message, 1×wait_for_message
```

Hana can project that summary to walk students through each agent's part.